**If I pull data into Claude through the Bitsight plugin, doesn't Bitsight keep a copy of the responses and feed that traffic into AI training?**

Bitsight's listing in the Claude marketplace says no on both counts. Its wording is: "Bitsight does not store API responses and does not use MCP traffic to train AI models." The first half concerns the responses that the Bitsight API returns through the Bitsight MCP server, the server that connects Claude to your Bitsight data. The second half concerns the traffic passing through that server. Both statements come from the listing and describe Bitsight's own practices.